**`claude mcp add` on a bare-process runner**

On a Claude Code self-hosted runner that runs as a bare process and not in a container, `claude mcp add --scope user` is run directly on the host, as the runner's user. Restart the runner afterwards, because it reads host config a single time, at startup.

```bash
claude mcp add --scope user sidecar -- /usr/local/bin/mcp-sidecar
```

The runner is the process that executes cloud sessions in a self-hosted environment, a public beta feature on Team and Enterprise plans.